**A computer use beta header doesn't widen model support**

The beta header belonging to a computer use tool version has no power to make a Claude model accept that version. When the model doesn't take the version, the request ends in a 400 error with the header present. Claude Opus 5.5 on the Claude API, for instance, refuses `computer_20251124`. The tool version has to change. A model that supports the computer use toolset can be sent `computer_toolset_20260801`; the other route is the earlier tool version listed for that model and platform, where such a version exists.